**Q: Non-salon GoHighLevel tasks in the MakeBox salon plugin: which part handles those?**

That job belongs to `more-gohighlevel-tools`, one of the components in the Beauty Salon CRM by MakeBox plugin for Claude. It reads or changes any part of GoHighLevel other than salon work, and it can show everything MakeBox is able to do there. It serves as a fallback, meant for use when no other installed skill fits the request. Salon tasks have their own components, such as `salon-bookings` for scheduling. According to the plugin's listing, the full set of MakeBox tools for GoHighLevel comes to more than 700 actions.